The answer a user receives from an application built on Claude and the Model Context Protocol (MCP) is written by Claude from the data that a tool returned. After the tool call completes, three steps remain: the tool results go to Claude, Claude composes its final response from them, and that response goes to the user. The component that forwards the results and delivers the reply is the application's server.